**Why a standalone skill is rejected**

Ingrid, a statistician at a labor agency, wrote a skill with a helper script, `clean.py`, and an `allowed-tools` line at the top of its `SKILL.md`. Her tenant administrator drops the zip into the admin portal, and it is refused.

When a skill is uploaded on its own in Claude for Government, the upload rejects content such as:

- Files outside the accepted text formats (`.md`, `.txt`, `.json`, `.yaml`, `.yml`, `.csv`), such as `.py` or `.sh` scripts
- Frontmatter fields, set in the header of `SKILL.md`, such as `hooks` and `allowed-tools`
- `!` commands in `SKILL.md`

The **Add plugins** dialog on the **Plugins** card says what to change. Ingrid removes `clean.py` and the `allowed-tools` field, zips the folder that holds `SKILL.md`, and the administrator uploads it again.